**To save setup time, can I bake my logins and my API-calling script into the agent's desktop image?**

Keep both out. With the computer toolset (beta, Python and TypeScript Claude SDKs), any target other than a throwaway machine calls for an isolated desktop:

- Give each session a dedicated container or VM with minimal privileges.
- Put no credentials in it.
- Add no host mounts.
- Install only the applications that the task needs.
- Run the code that calls the Claude API outside the container or VM.

The SDK doesn't set this up. Isolation is up to your driver and your deployment. It matters because a page or a notification on the screen can attempt to make Claude type into the wrong window or trigger an action with real effects.